Product groups, Link tokens, webhooks, flows and team invites are the account items that a brand using Subtotal can manage from inside Claude, and disconnecting a connection is possible there too. These administrative tasks sit alongside plain-English questions about shared retail purchases in one Claude marketplace plugin, which goes by the name Subtotal: For Brands.